One save, made after every choice is in place, completes the configuration: card, storage, and any key of your own come first. The workspace itself should be newly created, no matter how many your organization has, and the Default Workspace is excluded. It should receive no requests before you get to the part of setup where you check it with test requests. That sequence in the Claude Console turns on Enterprise Frontier Safeguards, in beta on Claude Models on Google Cloud (Anthropic managed).